Samir opened a draft pull request for a tricky refactor and wants early feedback, but Claude has stayed silent. Meanwhile a contributor's change from a fork sits in the same repository, also untouched. He has considered copying both into regular branches just to get a response.

Copying isn't necessary. Automatic reviews in Claude Code Review skip drafts and pull requests from forks, but a requested review works on both. Samir comments on each pull request:

```
@claude review
```

Requesting a review this way needs write access to the repository, which Samir has as a maintainer. He doesn't have to ask an admin first. The cost doesn't fall on him personally or on the contributor: reviews that developers request are billed to the organization.